**Q: The infringement triage in claude-for-legal already produced a claim chart, so I can use it for our infringement contentions, can't I?**

It isn't meant for that. The claim chart from the ip-legal plugin's `infringement-triage` skill is a first pass whose purpose is to identify the strongest and weakest mappings between the claim elements and the accused product. For a detailed element-by-element chart suitable for infringement or invalidity contentions, the skill in Anthropic's repository directs you to a different command:

```
/litigation-legal:claim-chart
```

That litigation claim chart builds the full version. It includes pin cites, claim construction flags, dependent claims, and the verification workflow that contentions require. The triage chart, by comparison, is built for each independent claim.